**How does Adam Ward's sales digest avoid suggesting the wrong people for an event? And what does a new hire with no accounts get?**

The prompt for the Claude Code digest that Ward built for Anthropic's sales reps has rules for both. After a seller flagged an engineering VP who had been recommended for a workshop aimed at knowledge workers, the prompt was changed so that contact titles are checked against an event's intended audience, and mismatches are dropped without comment. An industry gate keeps retail accounts off finance dinner invitations. Brand-new sellers who don't have accounts yet receive a short welcome note instead of a blank message.